**Q: How does my server prove to `auth.claude.com` that it's really my app? I read something about sending a JWT, but who signs it?**

Claude Platform OAuth (beta) uses JWT client authentication, RFC 7523, at three endpoints: the pushed authorization request (PAR) endpoint, the token endpoint, and the revocation endpoint. The JWT is called a client assertion. It's short-lived, your identity provider signs it, and your back end sends it to authenticate your OAuth app. The app itself doesn't issue or sign it.

Put the JWT in the `client_assertion` body parameter, along with `client_id` and `client_assertion_type` set to `urn:ietf:params:oauth:client-assertion-type:jwt-bearer`. A confidential client may send `client_secret` in place of the two assertion parameters.